Before adding a new tool to her team's Claude setup, an operations lead at a furniture workshop wants to know what comes in the package and which outside address it reaches. A colleague has suggested a plugin for putting internal dashboards online.

The plugin is Tiniest Cloud, and its Claude marketplace listing names three parts under "What's included". The first is the Tiniest Cloud connector, which connects to app.tiniest.cloud, so that is the address she was asking about. The second, named tiny, is for building and deploying apps, websites, dashboards and reports to Tiniest Cloud. The third, named tiny-design, deals with how things built for Tiniest Cloud should look and feel. She can check all three at claude.com/marketplace/plugins/tiniest-cloud, where the "Add to Claude" button also appears.